The MCP Registry Working Group (WG), which maintains the official Model Context Protocol (MCP) server registry, applies different authority levels to different decisions. Technical design within its scope is settled by WG consensus. Additive spec changes require WG consensus followed by Core Maintainer approval. Breaking or fundamental spec changes require both of those plus wider review. Expanding the group's scope requires Core Maintainer approval.